Business-pulse, the snapshot skill in Anthropic's small-business plugin, makes its export and share offers once, after the pulse has been presented. One is "Want me to save this as a file?", which means a copy in the owner's drive through the Files connector if available, not a second HTML download. The other is "Should I post this to your Slack?", which applies only if Slack is connected and the user confirms, because Slack write requires explicit approval. After a no or silence, Claude moves on without asking again.